**`scripts/run.sh` in the Daily brief quickstart**

`scripts/run.sh` checks a run of the Daily brief agent on Claude Managed Agents without waiting for the schedule. It prints three things: `session.error` events, the agent's last message, and the run records in the state store. A source that the agent could not read shows up among the error events, for example as `mcp_authentication_failed_error` naming `github`. To follow a run live, a separate command is used:

```
ant beta:sessions connect <id>
```